The `input_tokens` figure from the Claude API's `messages/count_tokens` method supports two checks before a request is sent. One compares it with the model's context window to confirm that the prompt fits. The other uses it to keep traffic within the rate limits of your usage tier. The figure is an estimate, so the input tokens used when the message is created might differ by a small amount.